Getty Images appears in the Claude marketplace on claude.com under the tagline "Search, license, and use premium visuals with ease." The listing presents an MCP server, an integration that gives Claude a set of named tools. According to that listing, the server helps users find a creative or editorial image or video for a project, confirm its usage rights, and license premium, non-AI generated, production-ready visual content directly from a Claude conversation.